**We just installed self-hosted Claude Managed Agents and never opted in to dynamic workflows, so I assume they're off and I can ignore them?**

No, they are on by default. Dynamic workflows, a beta feature, let an agent write a script that starts many agents, and your server runs that script in the background. Leave the feature on if your organization accepts agent-written code running outside a sandbox.

Three situations call for adjusting it:

* You need to limit how much a single task can spend on model requests.
* Background work is running and you need to stop it.
* Your organization doesn't permit code written by an agent to run outside a sandbox.